**Three cases for the `inline-tools-2026-09-15` beta**

The `inline-tools-2026-09-15` beta of the Claude API addresses tool sets that shift during a conversation:

- tools learned mid-session
- changes to a tool that keeps the same name
- connectors that re-list their tools

In each case it offers an append-only form, which leaves already-sent content unchanged. Models with preserved thinking, among them Claude Fable 5.2 and Claude Haiku 5.5, record the set of `tools` in each thinking block's signature, so an edited list would break the match. Check platform availability first.